How much certificate work should a team keep, and how much should it hand to the installed software? Two engineers at a seed catalog business disagree while planning Claude's link to their germination-test database.

MCP tunnels in Claude Enterprise offer three certificate options, which differ in what is left to the tunnel stack's setup component. CA stands for certificate authority.

| Option | Creates and adds the CA | CA key location | Issues and renews the server certificate |
| --- | --- | --- | --- |
| Setup token | Setup component | In the deployment | Setup component |
| Your own CA | You, then an Owner | In the deployment | Setup component |
| Your own server certificate | You, then an Owner | Your own certificate system | You |

The engineers should choose before installing, because changing the option on a running install means that a second install replaces the first.